**Q: When one of our agents fails, I can never tell whether the culprit was the prompt, a tool call or some service further down. How would Datadog Agent Observability help me narrow it down?**

Datadog Agent Observability correlates agent telemetry, the data an agent emits as it runs, with four other kinds of data: APM (application performance monitoring), logs, infrastructure and RUM (real user monitoring). According to Datadog's Claude Marketplace listing, this correlation lets teams pinpoint issues across prompts, models, tool calls and downstream dependencies. Datadog describes the capability as resolving issues "with full-stack context," since the agent's data is examined together with data from the rest of the stack.